Installed on a new server, a laundromat chain's maintenance agent refuses every call. The developer cannot tell whether the secret never made it into the environment or whether it loaded and simply isn't allowed to do this job.

Claude Managed Agents (beta) separates the two by status. HTTP 401 with `authentication_error` means the API key is invalid or missing. HTTP 403 with `permission_error` means the key lacks permission for the attempted operation.

On a 401, the checks are whether the key is present and valid, and whether it is actually sent, either in the `x-api-key` header or as `Authorization: Bearer <key>`. On a 403, the question moves to what that key is permitted to do.

Both names appear in the inner `error.type` of the JSON error body, so a single log line with that field settles which case the new server has.